**Q: I've used the Claude API for years with an older version string hardcoded. What version and beta values should I copy when I archive a vault?**

Anthropic's example requests for the beta Archive a Vault endpoint, `POST /v1/vaults/{vault_id}/archive`, send these two headers:

```
anthropic-version: 2026-10-21
anthropic-beta: managed-agents-2026-04-01
```

The pair is identical in all three examples: the direct Claude API at `api.anthropic.com`, Claude Platform on AWS, and Google Cloud (Anthropic managed). The host and the authentication method differ between those platforms, while the version and beta values stay the same. Both headers are defined as optional for this endpoint. If you want your request for archiving a vault (the store of credentials that agents use during sessions) to match the examples, use `2026-10-21` and `managed-agents-2026-04-01`.